Your credential travels to whichever address a cURL command names. For a self-hosted Claude Managed Agents server, that makes copied samples worth a check: one that still points to `https://api.anthropic.com` delivers the credential to Anthropic rather than to your server. This applies, for example, to the calls that archive or delete a session. Point your client at your server and write `$ANTHROPIC_BASE_URL` in place of the Anthropic address.